**Skills move with you, but one skills feature stays behind**

Your skills survive a move from an Anthropic-run cloud environment to a sandbox that you host, so most skill setup in Claude Managed Agents (beta) remains usable. One skills-related capability is tied to the cloud environment, however, and stops working once tools run on your own infrastructure. That capability is repository skill discovery. Check whether your sessions depend on it before you point them at a `self_hosted` environment.